**We're on Sonnet 4.6 and Haiku. Upgrade needed for app-triggered summaries?**

*Our main route uses `claude-sonnet-4-6` and a lighter route uses a Haiku model. I figured a new beta would skip both.*

Claude Sonnet 4.6 is supported. On-demand compaction, the beta Claude API feature (header `compact-2026-09-04`) that summarizes a conversation on request, works with these models from the three families:

- **Opus:** `claude-opus-4-6`, `claude-opus-4-7`, `claude-opus-4-8`, `claude-opus-5`, `claude-opus-5-5`, `claude-opus-5-6`
- **Sonnet:** `claude-sonnet-4-6`, `claude-sonnet-5`, `claude-sonnet-5-5`, `claude-sonnet-5-6`
- **Haiku:** `claude-haiku-5-5`

The one Haiku model listed is `claude-haiku-5-5`, so compare your lighter route's model ID against it. Several Fable and Mythos models support the feature as well. To check a model from code, call the Models API with the beta header and read its `capabilities.compaction`.